**Changing the sort order of Claude Academy enrollments**

Newest first by creation time is the order in which Claude Academy enrollments arrive when a request sets no sort options. For oldest first, send `order=asc` in place of the default `desc`. To sort by the most recent update instead, send `order_by=updated_at` in place of the default `created_at`. Ties on the timestamp are broken by `id`. Both parameters belong to List Academy Enrollments in the Claude API, which Claude Enterprise organizations without HIPAA readiness call with an Admin API key holding the `read:academy` scope.

```
GET /v1/organizations/academy/enrollments?order_by=created_at&order=asc
```